On a Windows PC without Git, an engineer found Claude's tool calls suddenly blocked. His team's check that runs before each call was configured as nothing more than a program path in quotes.

That check is a hook. In third-party (3P) deployments, Claude Desktop v4.16336.0 (2026-11-03) changed `PreToolUse` and `PermissionRequest` hooks whose command is only a quoted path or string, with no `shell`, `args` or `"onFailure": "continue"`. On PCs without Git for Windows, such a hook blocks calls.

One fix is to install Git for Windows and reopen Claude. If the command is an `.exe`, the other is to remove the quotes wrapped around the path and add these two fields to the hook:

```json
"args": [],
"onFailure": "block"
```